**Decision guide: picking the untyped accessor in the Anthropic Go SDK**

Two questions settle which tool to use when Go code needs something from the Claude API that the documented types don't expose: is the value going out or coming back, and where in the HTTP exchange does it sit? In the table, `message` stands for a response struct, for example the value that `client.Messages.New()` returns.

| Need | Direction | Use |
|---|---|---|
| An undocumented query-string parameter | Request | `option.WithQuery()` |
| An undocumented field in the JSON body, passed as a request option | Request | `option.WithJSONSet()` |
| An undocumented field in the JSON body, attached to the params struct | Request | `SetExtraFields` on that struct |
| A property missing from the struct definition | Response | `message.JSON.ExtraFields["my_field"].Raw()` |
| The raw form of a property that the struct declares | Response | `message.JSON.ID.Raw()`, or `Raw()` on another `JSON` entry |
| The complete response as JSON | Response | `message.RawJSON()` |

For requests, location decides first. A query-string value calls for `option.WithQuery()`. A body value has two routes: `option.WithJSONSet()` is supplied with the call, and `SetExtraFields` is a method called on the params struct itself.

For responses, check whether the struct knows the property. An unknown property is looked up by its string key in `ExtraFields`, whose type is `map[string]respjson.Field`, and `Raw()` is then called on the entry. A known property has a named entry directly under `JSON`, so `ID` is reached as `message.JSON.ID`. When no single property is the target, `RawJSON()` on the response struct hands back all of it.